**The read-only rulebook rule (Claude Code Migration Kit)**

"The rulebook is read-only inside any loop" is the first standing rule in the CLAUDE.md of Anthropic's Claude Code Migration Kit. The rulebook is the file of migration rules created in Step 1, at `migration/RULEBOOK.md`. Implementers, reviewers and fixers cite it while they work, but none of them edits it. Any amendment is queued for the human and applied between batches. CLAUDE.md gives its reason in one sentence: "The graded party does not relax its own grader."